**Troubleshooting: streaming timeouts with `createStream()` in the Claude API PHP SDK**

*Symptom: a timeout passed for one streaming call is not applied.* Check which option carries it. A bare `'timeout'` in `requestOptions:` is never enforced by the SDK, because a real timeout has to be set on the HTTP client. For a single `createStream()` call, the usual `'transporter'` option is also ignored. Put the Guzzle client under `'streamingTransporter'` in that call's `requestOptions:`:

```php
use GuzzleHttp\Client as GuzzleClient;

$requestOptions = [
    'streamingTransporter' => new GuzzleClient(['timeout' => 5.0, 'stream' => true]),
];
```

*Symptom: all the output shows up at once, or long streams are cut off.* The Guzzle client is probably missing `'stream' => true`. Without that setting, the application receives nothing until the complete response has arrived, and the timeout bounds the entire stream instead of just its start.

*Symptom: the stream starts, goes quiet, and the timeout never fires.* This is expected. On `createStream()`, the timeout stops mattering once the response has begun. Add `'read_timeout'` to the Guzzle client's options to put a limit on a mid-stream stall. The error for such a stall comes from the HTTP client, so the handling code has to expect an HTTP client error and not an SDK one.

*Symptom: the call takes several times longer than the timeout before failing.* Timed-out attempts are retried. The worst case is the timeout times (`maxRetries` + 1), plus backoff between attempts, and it ends with `Anthropic\Core\Exceptions\APIConnectionException`. To shorten that worst case, lower the timeout or lower `'maxRetries'` in `requestOptions:`.